An application built on task budgets, the advisor tool, or computer use did not have to wait for those features to catch up with Anthropic's May 28, 2026 model release. All three supported the new model on launch day. The model they added was Claude Opus 4.8, whose Claude API model ID is `claude-opus-4-8`.